A Claude Motion animation is an artifact created from the Motion template. Claude reads the user's prompt and builds the animation as code, and that code animates the text, charts, shapes, and images it contains. When viewed, the result plays like a short video. Claude Motion is in beta for Team and Enterprise plans.